**Q: I noticed `none` as a value for `safeguards_storage` on a Workspace in the TypeScript SDK. What does it stand for, and when did it appear?**

The value `none` is for zero data retention. The Anthropic TypeScript SDK added it to a Workspace's `safeguards_storage` field in version 1.23.0, released on 2026-12-18.

If you have code that reads `safeguards_storage` and branches on its value, and that code was written before 1.23.0, add a case for `none`. Treat it as the value that corresponds to zero data retention, not as a missing or unrecognized entry.